**Which tools in the Optilogic integration for Claude deal with agents and artifacts?**

The Claude Marketplace listing for Optilogic, a supply chain design and decision intelligence platform, shows five tools with "agent" in the name and three with "artifact" in the name.

Agent tools:

- `list_agents`
- `start_agent_session`
- `prompt_agent`
- `get_agent_response`
- `end_agent_session`

Artifact tools:

- `list_artifacts`
- `read_artifact`
- `save_artifacts`

Judging by the names, the agent group covers listing agents, starting a session, sending a prompt, fetching the response and ending the session. The artifact group covers listing, reading and saving. Note that `read_artifact` is singular, while `list_artifacts` and `save_artifacts` are plural.